The Claude Financial Data Analyst, a quickstart in Anthropic's claude-quickstarts repository, accepts image uploads and can generate charts, and its README notes that the two can be used together. The example it gives is a pie chart that shows what is most common inside a picture. Pie charts are the app's chart type for distribution analysis.